# Configuration review: narrowing what Chat reaches in Claude Desktop on 3P

An administrator of Claude Desktop on third-party (3P) proposed these entries for `disabledBuiltinTools`, the setting that turns off built-in tools by name:

```json
[
  "mcp__cowork__memory_list",
  "mcp__cowork__memory_read"
]
```

The change description read: "Separates project memory and stops Claude from searching old chats. Network access is already limited by `allowedEgressHosts`."

**Comment 1: the memory entries are right, with a side effect.** These two names keep project memory separate for every user. They also leave Claude unable to read the user's memory in scheduled tasks outside a project, which the description should mention.

**Comment 2: search has its own entries.** In version 19.56994.0 or later, Claude can search and read the user's other chats and tasks on the device unless the user or an administrator turns that off. To turn off the search and the list of tasks for everyone, add:

```json
[
  "mcp__session_info__list_sessions",
  "mcp__session_info__read_transcript"
]
```

Be aware that `mcp__session_info__read_transcript` also removes project chats.

**Comment 3: the network claim is too broad.** Commands in the advanced file analysis sandbox can reach the hosts in `allowedEgressHosts`, and the sandbox writes only to the conversation's `outputs/` directory. Plugins are different. The hooks and mods of a plugin that a conversation loads receive prompts and tool results. A hook's command and a mod's code run on the device as the user, outside the sandbox. Neither `allowedEgressHosts` nor tool policies apply to the requests that they make themselves.